The Claude Files API does not charge for file operations: uploading, listing and deleting files are all free. The cost appears when a file is put to use. Once a Messages API request references a file by `file_id`, the file content used in that message is billed as input tokens. Referencing a file by ID therefore saves the re-upload, but the content is still billed.